The finance lead at a wedding-planning app asks a developer a short question: which numbers decide what an agent session "costs" when it is checked against a spending cap? The app runs its own self-hosted Claude Managed Agents server.

Two settings supply the prices that the server uses to compute a session's cost for session budgets. `pricing.models` holds each model's token prices. `pricing.session_runtime_per_hour` holds the price, in US dollars, of one hour of a session running. That hourly price defaults to `"0"`, and it can also come from the environment variable `CMA_PRICING__SESSION_RUNTIME_PER_HOUR`.

In the YAML settings file, wrap every price in quotes:

```yaml
pricing:
  session_runtime_per_hour: "2"
  models:
    acme-sonnet:
      input: "3"
      output: "15"
```

Here `"2"` is the app's own example rate of two dollars per running hour.